Helen, an identity administrator at a university, was connecting the Claude apps gateway to the campus sign-in system and hit a mismatch. The system hands applications a certificate as their credential and does not issue a client secret, the shared string an application can use to prove who it is.

Claude Code 2.1.284 (September 28, 2026) addressed this by adding certificate client authentication between the Claude apps gateway and its identity provider, the service that handles sign-in. The method is named `private_key_jwt`. It was added for identity providers that issue certificate credentials instead of client secrets, which describes Helen's setup. She uses `private_key_jwt` as the gateway's client authentication method, and the gateway then identifies itself to the campus system with the certificate credential.